**Q: I'm curious about the engineering side. How did day-to-day work change for Parcha's developers once they brought in the Claude Agent SDK?**

Parcha's team describes a move away from patching special cases. In Anthropic's customer case study, the team says that before the Agent SDK, "a significant part of our energy was spent on dealing with edge cases and building rigid workflows." Those workflows solved the problem for most of Parcha's current customers but were very hard to generalize to a broader set of use cases. With the Claude Agent SDK as a key component of Parcha's agentic engine, the compliance company's engineers shifted their focus to building tools and LLM applications that solve real problems while strengthening regulatory programs.